The Vercel Services guide for Claude Managed Agents (vercel.com/kb/guide/claude-managed-agents-vercel-services) works through deploying Anthropic's chat-sdk quickstart end to end. It covers the page and the API as two services in one project, `vercel.json` rewrites for `/api/*`, and the function max duration that a held response needs. It also covers the `server.ts` and Vite config, which the quickstart's repo, anthropics/claude-quickstarts, does not ship.